# Comparison: what the policy-redraft skill rules out and what it asks for

The `/regulatory-legal:policy-redraft` skill, in the regulatory-legal plugin of Anthropic's claude-for-legal repository, produces a proposed markup that closes one gap between a policy and a regulation. In four situations it sets a narrower course for Claude than simply doing more.

| Situation | Ruled out | Instructed instead |
|---|---|---|
| The rule text is partial or ambiguous | Supplementing it silently | Offer the options and wait |
| A change to the wording is needed | A larger edit than necessary, or restyling the whole policy | Strike a word before a sentence, a sentence before a paragraph, a paragraph before a section |
| A section is not affected by the gap | Editing it | Leave it alone |
| A second gap turns up during drafting | Fixing it silently | Flag it in the memo's reviewer note |

The first row applies the plugin's "no silent supplement" rule, which lives in CLAUDE.md. The user can paste the full text, point at the primary source, allow a web search with a verify tag, or stop, and Claude waits for that choice.

The third row comes with a stated reason. According to the skill, a redraft that touches sections outside the gap "looks like the AI opined on things it wasn't asked to opine on, and makes the review harder."

The last row covers a provision that is clearly out of step with the rule but wasn't in the original gap. The reviewer note names the provision and the requirement it appears to have a related issue with, states that it is not included in this redraft, and suggests considering a follow-on gap.